An `mcp_toolset` can allowlist tools and defer their loading at once. In the Claude Messages API's beta MCP connector, deferred loading (`defer_loading: true`) means a Model Context Protocol (MCP) tool's description is not sent to the model initially.

```json
{
  "type": "mcp_toolset",
  "mcp_server_name": "google-calendar-mcp",
  "default_config": {"enabled": false, "defer_loading": true},
  "configs": {
    "search_events": {"enabled": true, "defer_loading": false},
    "list_events": {"enabled": true}
  }
}
```

`search_events` is enabled and not deferred. `list_events` is enabled and inherits `defer_loading: true` from `default_config`. The server's remaining tools are disabled.